**Managing saved memories in Claude Code for VS Code**

Reading, changing or removing Claude Code's saved memories from inside the VS Code extension has two conditions: auto memory must be switched on, and the extension must be at v2.1.275 or newer. Switching auto memory itself on or off needs only v2.1.274. Both tasks start the same way, by typing `/` in the prompt box and selecting **Memory** from the command menu.